**Why a project is missing from the suggestions**

Lena, a data engineer, keeps her projects under `~/work`. While handing Claude Code an unattended task, she types `@` to pick a folder. She sees `etl` but not `quarterly report`, which is also a Git repository.

She is using the dispatch input of agent view, the research preview screen opened with `claude agents`. Typing `@` there lists three kinds of target directories:

- Git repositories one level below the launch directory
- Registered git worktrees of the launch repository that live inside its directory tree, such as those Claude creates under `.claude/worktrees/`, labeled with their checked-out branch
- Any directory that already has a session in the list

A directory whose name contains a space isn't listed, which explains the gap. Lena can instead `cd` into that directory and run `claude --bg "<prompt>"`.